**Logging question. For auth failures, timeouts and invalid requests from Claude in a Foundation Models app, which Swift types do I match on?**

Claude for Foundation Models (the beta Swift package targeting the OS 27 betas) reports them in three different ways:

- **Authentication failure:** `ClaudeError.missingCredential`. If the app authenticates with App Attest, Apple's service for proving that a build is genuine, you get `ClaudeError.attestationFailed` instead.
- **Timeout:** `LanguageModelError.timeout`, thrown when a request runs longer than the configured timeout.
- **Invalid request, permission error and other unmapped API errors:** nothing public to match. Use a general `catch` and log `error.localizedDescription`, which holds the API's error message.

One exception applies to invalid requests: when the error message contains the word `context`, the failure surfaces as `LanguageModelError.contextSizeExceeded`.